Seven fields of the Control block in Anthropic's Compliance API remote session messages have open sets of values: `subtype`, `decided_by`, `scope`, `reason`, `approval_basis`, `caller_permission_mode` and `code`. A Control block is a content block with `type: "control"` that records events such as permission requests and answers. Each of these fields may gain new values. If `subtype` is none of `permission_request`, `permission_response`, `remote_tool_call` or `remote_tool_result`, the block can carry further fields, and a client should keep it rather than raise an error.